**Version pins, deployments, and listing agents after an upgrade**

Version pins, scheduled deployments, and agents that list another agent all keep the old agent version after a model update in Claude Managed Agents (beta). Each of them therefore stays on the old model until you move it to the new version. The work can cascade: updating a listing agent so that it references the new version gives that agent a new version as well. Whatever pins, deploys, or lists that second agent then needs moving too, and the same check repeats for every agent updated along the way.